Four questions frame a request for interface copy in Anthropic's Design plugin. What screen, flow or feature is this? What is the user trying to do, and how do they feel? Should the wording be formal, friendly, playful or reassuring? Do character limits or platform guidelines apply? The answers supply context, user state, tone and constraints, which are the four inputs requested by the plugin's ux-copy skill.